A founder with ten engineers watches her product grow and assumes the only way to keep pace is to double the team, with all the extra coordination that brings.

Anthropic's article on the key benefits of agentic coding calls breaking the linear relationship between system complexity and team size the most strategic benefit of AI coding agents. Traditionally, it says, more complex software demands proportional increases in headcount, and communication overhead rises. A single agent, in the article's account, works across multiple areas of a large codebase without that overhead, management hierarchy, context switching or fatigue. The article claims that a team of ten engineers supported by agentic systems tackles workloads that traditionally require twenty or thirty. It frames this as multiplying developers' effectiveness rather than replacing them.